Claude Sonnet 5.5 (`claude-sonnet-5-5`) is cheaper than Claude Opus 5.6 for both input and output. Messages API code that moves up to Claude Opus 5.6 meets a data retention requirement and a lower default effort level, among other changes. The `between_tools` thinking type has to be removed as well, because Claude Opus 5.6 rejects it. Valid choices are to omit `thinking` or to set its type to `"adaptive"`.